**Receiving audio events in a Zoom Windows Meeting SDK app**

An app that wants to react to audio status changes, active speakers, host unmute requests or the mute-on-entry setting writes a C++ class with a callback for each. In the Zoom plugin's example these are `onUserAudioStatusChange(IList<IUserAudioStatus*>*)`, `onUserActiveAudioChange(IList<unsigned int>*)`, `onHostRequestStartAudio(IRequestStartAudioHandler*)` and `onMuteOnEntryStatusChange(bool bEnabled)`. Those four are only part of what is required, since all pure virtual methods of the base interface need an implementation. The base interface is `IMeetingAudioCtrlEvent`.

```cpp
void AudioEventListener::onMuteOnEntryStatusChange(bool bEnabled) {
    std::cout << "[AUDIO] Mute on entry: " << (bEnabled ? "enabled" : "disabled") << std::endl;
}
```